**I made a typo in the provider name for Claude Desktop. On one machine it shows a configuration error, and on another it acts as if I never configured anything. Why the difference?**

The result of a misspelt `inferenceProvider` value depends on where the value came from. That key selects the inference backend in Claude Desktop on 3P.

If a machine-wide MDM profile delivered it, the misspelt value still asks for third-party mode, and the app then shows a configuration error.

If it came from the local configuration file, or from Windows policy under `HKCU`, the misspelt value reads as unset. An unset `inferenceProvider` means standard mode, unless another key such as `bootstrapUrl` asks for third-party mode.

Fix it by using a valid value: `gateway`, `anthropic`, `anthropicAws`, `bedrock`, `mantle`, `vertex`, `anthropicGoogleCloud` or `foundry`.